**Q: I'm new to the Claude API and writing PHP. The key I was given isn't tied to a single workspace. How do I tell the SDK which workspace a request is for?**

The PHP SDK gives you two ways. The first is per call: add the named argument `workspaceID:` to each `create()` call. The second covers the whole client: register a middleware, a function that each request passes through, and have it set the `anthropic-workspace-id` header to your `wrkspc_...` value. You register it in the `'middleware'` array of the client's `requestOptions:`.

The middleware saves you from repeating the ID, and its header also reaches the tool runner and the Managed Agents methods. Both approaches can be combined, since a `workspaceID:` on a call wins over the middleware's header.